**Sign-up works on my test server. Can I go straight to Anthropic's review?** I'd submit from my test app, since that's the one I verified.

**Answer:** You'd be skipping a stage and using the wrong app. Launching sign-up from your connector (the beta **Continue with Claude** dialog box) goes like this:

1. Set it up and check the result on your test server, which you've done.
2. Deploy to the authorization server that your listing uses, and try it on the connector's test page on claude.ai.
3. Request Anthropic's review.

For steps 2 and 3, work in the Claude Console with the OAuth app that your live server uses. The test app isn't the one involved at those stages.